marketing-monday, the growth briefing skill in Anthropic's Small Business plugin, supports four output preferences besides its default HTML artifact: docx, md, notion and canva. The same content then goes out as a DOCX or markdown file, as a Notion page created through the connector at a named destination without overwriting anything, or as a Canva Doc made through the Canva connector, with a new design each run, named with the date, and tables turned into lists. If Notion or Canva is not connected, Claude is told to fall back to the visual artifact and say that is why.